**Q: Some sessions on our 0.20.0 install of self-hosted Claude Managed Agents use async tools. Can I pause them, redeploy the older release and pick them up again there?**

Don't count on resuming them. Turns in a session that uses async tools can fail on the old release. Handle these sessions before you redeploy, while 0.20.0 is still running: let each one finish its work, and then archive it. Allow time for this in your rollback schedule, since it comes ahead of the outage in which you replace the new release with the old one.